**Q: Where does the OAuth callback address go in a Rivet `.env`, and when is it needed?**

It goes in `RIVET_REDIRECT_URI`. The Rivet SDK reference in the partner-built Zoom plugin for Claude defines this key as the redirect URI for the install/callback flow, and it is required only for User OAuth. A setup that uses only Server-to-Server OAuth can leave it out.

The value comes from the Zoom App Marketplace, under OAuth settings -> Redirect URL. In the reference's example `.env`, the key has a placeholder for the development host:

```env
RIVET_REDIRECT_URI="http://YOUR_DEV_HOST:4002"
```